The 5-minute cache and the 1-hour cache, the two lifetimes offered by Claude prompt caching, behave the same with respect to latency. With either one, you generally see improved time-to-first-token (the wait before the response begins) for long documents. Setting `"ttl": "1h"` in `cache_control` changes how long an entry lasts and what it costs, and it leaves the latency behavior as it is.